**I assumed connecting Claude to Microsoft 365 gives it admin-level reach across everyone's files. True?**

No. The Microsoft 365 connector for Claude uses delegated permissions, which means Claude acts with the signed-in user's own access. For a work or school account, a person reaches only the Microsoft 365 data they already have permission for. They can't use Claude to get around SharePoint sharing settings or folder permissions, and other users' private files and emails stay out of reach.

One limit to know: the connector doesn't evaluate your Microsoft Purview data loss prevention (DLP) policies itself.